**Q: Say Claude Code runs a script in its bash sandbox, and that script launches other programs. Are those restricted too? What enforces it?**

They are restricted. Anthropic built Claude Code's sandboxed bash tool, announced on October 8, 2025, on top of OS-level primitives such as Linux bubblewrap and macOS seatbelt, so the operating system level is where the restrictions are enforced. The limits cover more than Claude Code's direct interactions. They also apply to any scripts, programs or subprocesses that a command spawns, so the programs launched by your script fall under the sandbox's restrictions as well.